**Q: What is Braintrust, and how does it use Claude?**

Braintrust is an AI-powered recruiting platform. Anthropic's customer case study lists it as a small company in the recruiting industry, located in North America, that builds on the Claude Platform. It uses Claude for two groups at once: the clients who are hiring, for whom Claude speeds up the hiring process, and the job seekers on the platform, whom it helps advance their careers. The Claude-powered features described in the case study include AIR (AI Recruiter), which conducts initial screening interviews, and a Job Description Generator that helps clients write postings.